**Is there a full list of Anthropic's recommended ways to cut down made-up answers from Claude? I only know about asking for sources.**

Anthropic recommends seven techniques for reducing hallucinations (factually wrong or context-contradicting output), sorted into two tiers.

The three basic strategies are:
- letting Claude say "I don't know"
- grounding answers in direct quotes, suggested for documents over 20k tokens
- verifying claims with citations, which is the one you already use

The four advanced techniques are:
- chain-of-thought verification, which reviews summarized thinking
- best-of-N verification, which compares several runs of one prompt
- iterative refinement, which feeds outputs into follow-up prompts
- external knowledge restriction, which limits Claude to the provided documents

Together they reduce hallucinations significantly without removing them, so critical information still needs validation.